To pass a credential along with model calls, a developer at a recipe-planning app once added a custom header and spelled its name `x_api_key`, with underscores. That was on release 0.18.0, and an upgrade to 0.20.0 is next.

In self-hosted Claude Managed Agents, custom headers of this kind live under `inference.headers`. Release 0.20.0 reads each underscore in such a name as a hyphen. The name `x_api_key` therefore becomes `x-api-key`, which is reserved, and the server doesn't start when a header name is reserved.

The fix is to delete the `x_api_key` entry from the new release's settings before upgrading. Renaming it to the hyphenated spelling wouldn't help, because `x-api-key` is the reserved name itself. While editing, the developer also looks for repeated names, which stop 0.20.0 from starting as well.